Fetching filings for any tier requires no manifest-building step, because all five size-tiered document manifests come with the folder. The default tier's list, `manifest_core.json`, is fixed. The other four (quickstart, mini, standard and full) can optionally be refreshed from SEC EDGAR, and that refresh belongs ahead of the fetch, not after it. The script that performs it, leaving core untouched, is `build_manifest.py` in the knowledge-wiki quickstart of the anthropics/claude-quickstarts repository.